**`getSessionMessages()` in the TypeScript Agent SDK**

`getSessionMessages()` reads the user and assistant messages from a past session's transcript. It belongs to the TypeScript Agent SDK, `@anthropic-ai/claude-agent-sdk`. The first argument, `sessionId`, is required and is the UUID of the session to read; `listSessions()` is the function that finds such UUIDs. The second argument is an optional options object, and the promise resolves to an array of `SessionMessage` items.

```typescript
function getSessionMessages(
  sessionId: string,
  options?: GetSessionMessagesOptions
): Promise<SessionMessage[]>;
```